**Full control over tool input assembly in Python**

A developer using the Anthropic Python SDK who wants to assemble Claude's streamed tool input personally needs a buffer per tool block and a parse that survives bad JSON, since validity is not guaranteed. The loop opens a buffer when a `tool_use` block starts, extends it with each fragment, and parses when that block stops. The buffers live in `tool_inputs`, a `dict[int, str]` keyed by `event.index`.

```python
import json
import anthropic

client = anthropic.Anthropic()
tool_inputs: dict[int, str] = {}

with client.messages.stream(
    model="claude-opus-5-6",
    max_tokens=65536,
    tools=[
        {
            "name": "make_file",
            "description": "Write text to a file",
            "eager_input_streaming": True,
            "input_schema": {
                "type": "object",
                "properties": {
                    "filename": {"type": "string"},
                    "lines_of_text": {"type": "array"},
                },
                "required": ["filename", "lines_of_text"],
            },
        }
    ],
    messages=[{"role": "user", "content": "Write a poem to poem.txt"}],
) as stream:
    for event in stream:
        match event.type:
            case "content_block_start" if event.content_block.type == "tool_use":
                tool_inputs[event.index] = ""
            case "content_block_delta" if event.delta.type == "input_json_delta":
                tool_inputs[event.index] += event.delta.partial_json
            case "content_block_stop" if event.index in tool_inputs:
                raw_input = tool_inputs[event.index]
                try:
                    parsed = json.loads(raw_input)
                except json.JSONDecodeError:
                    print(f"Could not parse: {raw_input}")
                else:
                    print(f"Parsed input: {parsed}")
```